Developers who build or review an agent for the people who operate a store, a property, a subscriber base or a venue need to know how the reference merchant agent in anthropics/commerce-agents works. That means its flows, how it stages changes for host approval, how figures come from tool results, and how the analysis delegate, store memory, components and marketplace rules behave. The commerce-builder plugin for Claude Code collects this guidance in one skill, which loads when a conversation matches its description. That skill is named `commerce-merchant-operations`.